**First-run prompts of `ant auth login`**

`ant auth login`, the sign-in command of Anthropic's `ant` CLI for the Claude API, asks for up to two selections the first time you use it. After the browser opens, you choose an organization, but only if you belong to more than one. Then you choose a workspace. A member of a single organization goes straight to the workspace choice.